Confidential financial documents and grant applications from nonprofits were going to pass through Grant Guardian, so data handling weighed heavily when the Patrick J. McGovern Foundation picked an AI model for the tool. The foundation compared several models. According to its Claude Enterprise case study, value alignment with Anthropic, and above all the approach to data privacy, led it to select Claude.